Claude Managed Agents (beta) data is covered by customer-managed encryption keys (CMEK) on Claude Platform. The customer's key encrypts agent configurations, environments, webhooks, and sessions along with their events. It also encrypts memory stores (beta), including their memories and memory versions, as well as dreams (research preview). These items are named explicitly as covered even though they are in beta or research preview.